A webhook handler that receives a `deployment_run` event from Claude Managed Agents (beta) already has what it needs to look up the run that a scheduled deployment produced. The event's `data.id` value is the run ID. Placing that value in the path of the single-run retrieval endpoint returns the record for that one trigger attempt, with no need to list all runs. The endpoint is `GET /v1/deployment_runs/{deployment_run_id}`.